**Question:** Our chat UI forwards whatever the user types as `user.message`. It started returning 400s right after the Managed Agents session went idle on cost. What's going on?

**Answer:** The session is at or over its budget, the hard spend ceiling available in beta for Claude Managed Agents sessions. In that state, any event that would start new work, `user.message` included, is rejected with a 400 error. The error names the events that are still accepted, which are the ones that settle work already in progress: `user.tool_confirmation`, `user.tool_result`, `user.custom_tool_result` and `user.interrupt`. Settled results are recorded without triggering a new model request, and the session stays paused. To get moving again, update the session to change or remove its budget, which resumes the work the budget paused.